**Could someone paste a loop that hits Claude at every effort level and prints one line per level? Python, please.**

This follows Anthropic's effort sweep for the Python SDK, where effort (the number of tokens Claude spends on a response) is the only thing that changes:

```python
import time
import anthropic

client = anthropic.Anthropic()
prompt = "A real request from your app"

for effort in ("low", "medium", "high", "xhigh", "max"):
    started = time.monotonic()
    response = client.messages.create(
        model="claude-opus-5-6",
        max_tokens=16000,
        output_config={"effort": effort},
        messages=[{"role": "user", "content": prompt}],
    )
    seconds = time.monotonic() - started
    details = response.usage.output_tokens_details
    thinking = details.thinking_tokens if details else 0
    output = response.usage.output_tokens
    print(f"{effort}: {output} output, {thinking} thinking, {seconds:.1f}s")
```

The model, `max_tokens` and prompt stay fixed across iterations. Each printed line gives the level, output tokens, thinking tokens and seconds measured with `time.monotonic()`. If you switch models, delete any level the new model lacks from the tuple.